**Adding files: the Amazon Bedrock version**

Adding files to a session follows a different procedure in Claude Managed Agents on Amazon Bedrock (beta) than in the Claude API guides. There is no Files API. A new session instead names the files and folders that it needs. Those can be in the sandbox where its tools run or, if the sandbox is AgentCore Runtime, in Amazon S3 buckets. GitHub repository resources are also unavailable on Amazon Bedrock.